**Two skill chains compared in the Zoom plugin's Team Chat bot use case**

The AI-powered Team Chat bot use case in the Zoom plugin (Anthropic's `knowledge-work-plugins` repository) shows how the plugin's skills pass a single request along. Two of its examples have the same four-step shape and differ in what happens at each step.

| Step | Create a meeting from chat | Find a user and start a DM |
|---|---|---|
| User types | `/bot schedule a team standup tomorrow at 10am for 30 minutes` | `/bot who is John Doe?` |
| 1. `zoom-team-chat` | Receives the command via webhook | Receives the query |
| 2. Language model | Parses a "create_meeting" intent | Identifies a "find_user" intent |
| 3. `zoom-rest-api` | Creates the meeting | Searches users |
| 4. `zoom-team-chat` | Sends a confirmation with buttons | Shows user info with a "Send DM" button |

An intent is the action that the model reads from the user's words. Both chains draw on the same two skills: `zoom-team-chat`, the primary skill for chatbot functionality, and `zoom-rest-api`, which handles meeting creation and user management. Neither chain names the two skills that the use case marks optional, `oauth` for user authentication flows and `zoom-meeting-sdk` for advanced meeting integrations.

Each chain ends with something to click. For the meeting chain, the sample code defines the buttons in an `actions` element, where every button carries `text`, `value` and `style`. `meetingData` is the parsed response from creating the meeting.

```javascript
{
  type: 'actions',
  items: [
    { text: 'Join Meeting', value: `join_${meetingData.id}`, style: 'Primary' },
    { text: 'Share Link', value: `share_${meetingData.id}`, style: 'Default' }
  ]
}
```

"Join Meeting" is the `Primary` button and "Share Link" the `Default` one, and both values embed the meeting's ID after a prefix.